**How complete is the file that /init produces in Claude Code?**

Treat it as a first draft. Anthropic's guide to CLAUDE.md files says to "Think of /init as a starting point, not a finished product." The `/init` command analyzes your project and generates a starter CLAUDE.md, the configuration file that gives Claude persistent project context. According to the guide, that generated file captures obvious patterns but may miss nuances specific to your workflow. The advice is to review what Claude produces and refine it so that it matches your team's actual practices.